A product analyst at a logistics company compares two language models on a routing task and finds that one scores worse. She wants to know whether that gap says anything about the model itself.

The Phase 1 audit checklist (`references/audit.md`) of the eval-audit-and-sweep skill, from Anthropic's "Picking the Right Model" workshop at the Code with Claude conference, addresses this under harness design. The harness is the code that sets up, runs and records each trial, meaning everything around the model call. The checklist names **conflation** as the central failure mode there. Conflation happens when a non-model artifact, such as an infra error, a truncated response, a broken tool or a retry delay, lands in the same column as a genuine model result. The eval then attributes to the model something that belongs to the plumbing, so part of her gap may not be the model's.